**Worked Example: A Writing Request in Spiral by Every**

Spiral by Every powers the writing agent behind its API and CLI with two features of Claude Managed Agents. Multiagent orchestration lets a lead agent delegate pieces of a job to other agents, and outcomes grades output against a written rubric. Suppose a user asks Spiral for multiple drafts.

**Intake.** The lead agent, which runs on Haiku, fields the request and asks quick follow-up questions if they are needed.

**Drafting.** The lead agent hands the writing to subagents running on Opus. Since the user wants multiple drafts, the subagents run in parallel. In multiagent orchestration generally, specialist agents work in parallel on a shared filesystem and contribute to the lead agent's overall context. The lead can check back in with them mid-workflow, because events are persistent and every agent remembers what it has done.

**Scoring.** Each draft is scored against a rubric of Every's editorial principles and the user's voice, both pulled from memory. With outcomes, the evaluation comes from a separate grader working in its own context window, so the reasoning of the agent being graded does not influence it. If the output falls short of the criteria, the grader pinpoints what needs to change and the agent takes another pass.

**Delivery.** Spiral returns only the drafts that clear the bar. Writing quality is Spiral's core value, and outcomes is how it enforces that quality.

**Tracing.** A developer using multiagent orchestration can follow every step in the Claude Console: which agent did what, in what order, and why.